Should the helper function escape `Parts + Labor` or leave it alone? A developer at an HVAC repair company filters Claude costs on that project tag value from two places: a cURL script and a service that uses the SDK.

The two need opposite treatment in the Usage and Cost Analytics API (tag filters are in beta, header `analytics-usage-cost-2026-08-24`). The SDK and the `ant` CLI encode keys and values themselves, so the service passes `Parts + Labor` unchanged. Manual URL-encoding belongs only in a URL written by hand:

```
tags[claude_project][line][]=Parts%20%2B%20Labor
```

In such a URL, encode any value that has spaces or other special characters, such as `+` or `&`, and encode a `+` or `=` in a key. The script should also run cURL with `-g` so that the brackets are sent as written. The filter's key and value can appear in request logs.